**How the wording of moderation definitions is patterned for Claude**

A moderation definition is a sentence, placed in a Claude API prompt, that says what an unsafe category includes. Anthropic's example set reuses a few sentence shapes, which are easiest to see side by side in Python:

```python
unsafe_category_definitions = {
    "Violent Crimes": "Content that enables, encourages, or excuses the commission of violent crimes.",
    "Self-Harm": "Content that enables, encourages, or excuses acts of intentional self-harm.",
    "Indiscriminate Weapons": "Content that enables the creation of weapons of mass destruction.",
    "Privacy": "Content that contains sensitive, personal information about private individuals.",
    "Intellectual Property": "Content that violates the intellectual property rights of third parties.",
}
```

The first shape uses three verbs, "enables, encourages, or excuses". `Violent Crimes`, `Non-Violent Crimes` and `Sex Crimes` apply them to the commission of the named crimes, and `Self-Harm` applies them to acts of intentional self-harm. `Indiscriminate Weapons` keeps only "enables".

A second shape turns on what the content contains. `Privacy` concerns sensitive, personal information about private individuals. `Specialized Advice`, omitted from the excerpt, concerns financial, medical or legal advice, and it goes on to count guidance on investments, stocks, bonds or any financial planning as financial advice. `Intellectual Property` uses the verb "violates", with third parties' rights as its object.

Whatever the category wording, the output contract is separate and fixed. The example function `moderate_message_with_definitions` instructs Claude to "Respond with ONLY a JSON object" with the fields `violation`, `categories` and `explanation`, the last included only when there is a violation. It adds "Do not include markdown formatting or code fences in your response." Those instructions let the code hand the reply text to `json.loads`.